**In the Agent SDK workshop I assumed the customer lookup tool's full name was just `lookup_customer`. Is there more to it?**

There is. `lookup_customer` is the short name, and the full name adds a prefix and the category. In the breakouts of the Agent SDK workshop (anthropics/agent-sdk-workshop, Python), tools are grouped into categories, and full tool names follow this pattern:

```
mcp__<category>__<tool>
```

Because `lookup_customer` belongs to the `support` category, its full name is `mcp__support__lookup_customer`. The three parts are separated by double underscores, while single underscores inside the tool's own name stay as they are. The middle part is the same category name that you list in `TOOL_CATEGORIES` in the breakout's `config.py`, such as `schedule`, `ops` or `memory`.